**`web_fetch` and `web_search` each get an allowlist**

`web_fetch` and `web_search` are the web tools in Claude Managed Agents (beta), and each one takes its own `allowed_domains` list (Java and PHP: `allowedDomains`; C# and Go: `AllowedDomains`). The two lists follow different rules. For `web_fetch`, include only the sites the agent needs. For `web_search`, include the sites you want results to come from.